**Recording an event or a feature use from a Claude Code plugin**

A row named `tengu_plugin_<event>` in Claude Code's first-party analytics records a single plugin event, while one named `tengu_feature_<kind>` records a single use of a feature, carrying a `feature_name` and the properties given with it, matching the CLI's own feature events. The built-in `telemetry` mod produces both, and either promise resolves at the moment the row enters the queue. The event row comes from `log` and the feature row from `mark`:

```ts
$.telemetry.log({ event, props })                      // tengu_plugin_<event>
$.telemetry.mark({ feature, kind, reason?, props? })   // tengu_feature_<kind>
```